**Two workspaces, two different transition periods**

Kofi is moving two existing Claude Platform workspaces of a comic-translation service onto the company's own bucket. He wants to know where data goes between saving the setting and the setting working.

The setting is customer-owned storage in Enterprise Frontier Safeguards (EFS, in beta), which keeps Sealed Safety Data in a bucket in your cloud account. It doesn't take effect right away. His first workspace follows the general rule: until the change takes effect, its Sealed Safety Data might go to Anthropic-managed storage, so he sends it only test requests.

His second workspace is on Legacy Zero Data Retention (ZDR) and is getting its first bucket. On Claude Platform, that case is the exception: until the change takes effect, Anthropic retains no more of the workspace's data than on Legacy ZDR.